Data residency on Claude Platform consists of two location controls. Inference geo determines where model inference runs. Workspace geo determines where data is stored at rest. The first concerns the place where the model processes requests, and the second concerns storage, so each term answers a different question about location.